**Q: Is there a fast way to prove that a missing message loop is why `onAuthenticationReturn()` never gets called in my Windows Meeting SDK app?**

Yes. The Zoom plugin's troubleshooting checklist for the Zoom Meeting SDK for Windows, in Anthropic's knowledge-work-plugins repository, offers a minimal test loop:

```cpp
while (!g_authenticated) {
    MSG msg;
    while (PeekMessage(&msg, NULL, 0, 0, PM_REMOVE)) {
        TranslateMessage(&msg);
        DispatchMessage(&msg);
    }
    std::this_thread::sleep_for(std::chrono::milliseconds(100));
}
```

The outer loop keeps running until `g_authenticated` becomes true. On each pass it translates and dispatches the pending Windows messages, then sleeps for 100 milliseconds. If the `onAuthenticationReturn()` callback suddenly fires once this code is in place, the checklist considers the missing message loop confirmed as the cause.